**Q: I set `sessionStatusLine` and installed the program. How do I check that it worked?**

Quit Claude Desktop and reopen it. Then either open an existing session, or start a new session and send a message. The status line, the one line of text that your program prints, appears above the message box in the Claude and Code tabs. If you test with a new session, don't stop at the empty conversation, because sending a message is part of the check. These steps apply to Claude Desktop on third-party (3P), version 4.4212.0 or later, which is the minimum for the status line.